# Important and Minor Entries in the Deck Check Report Compared

In Anthropic's anthropics/financial-services repository, the Pitch Agent plugin's ib-check-deck skill carries the file `references/report-format.md`. It defines a Markdown template for a "Deck Check Report" on a presentation, together with a three-level severity classification for the issues found. Below the top level, Critical, sit two sections whose entries have different shapes.

| | Important Issues | Minor Issues |
|---|---|---|
| Subsection | Language Polish | Formatting |
| Heading line | Issue type and slide | Issue type and slide |
| Body | Current quoted text and a suggested replacement | A description and fix |

Both kinds of entry begin the same way, but a Language Polish entry pairs the existing words with new ones, while a Formatting entry uses one line to describe the problem and its remedy:

```markdown
### Language Polish
1. **[Issue type]** (Slide X)
   - Current: "[quoted text]"
   - Suggested: "[replacement]"

### Formatting
1. **[Issue type]** (Slide X)
   - [Description and fix]
```

The problems that the skill rates as Minor, which it calls polish items, are font or color inconsistencies, date format variations, spacing or alignment issues and orphaned text.

Each of the two subsections has a counterpart in the Final Checklist that ends the report. Of its five checkboxes, "Language meets IB standards" (IB meaning investment banking) lines up with Language Polish, and "Formatting consistent" lines up with Formatting. The remaining three boxes are "Numbers reconciled," "Narrative matches data" and "Charts sourced."